Three students building a campus lost-and-found app in Ruby each have their own way of reaching the Claude API. One exports `ANTHROPIC_API_KEY`, another has `ANTHROPIC_AUTH_TOKEN` set, and the third signed in with `ant auth login`. Their code has grown a chain of conditionals to pick the right credential.

None of that branching is needed. In the Anthropic Ruby SDK, a client created with no arguments resolves credentials from the environment, and all three sources are supported:

```ruby
require "anthropic"

client = Anthropic::Client.new
```

This is the preferred form for local development, and it keeps a hardcoded key out of the project. The explicit form exists for cases where one specific key must be injected:

```ruby
client = Anthropic::Client.new(api_key: "your-api-key")
```

The third student should know that, through at least gem 2.22.0, the client reads an `ant auth login` sign-in but never renews it.